A travel-booking assistant's on-call developer notices that the last-checked time for the company's bucket in the Claude Console is two days old, while its status still reads **Active**. He wonders whether an unchanged label means all is well.

It doesn't. The bucket is customer-owned storage for Enterprise Frontier Safeguards (EFS, in beta), which Anthropic checks daily. When that check is inconclusive, both the status and the last-checked time are left as they were, even if the bucket has stopped working. An old timestamp beside **Active** is therefore no evidence of health today.

A related case affects the company's previous bucket, marked **Draining** because a workspace once used it and none does now. Its label stays **Draining** even when it fails the check. The developer shouldn't wait for that bucket's status to change to **Failed last check**.